The homepage setting of a Sign in with Claude OAuth app (beta) needs a value before you publish, entered on the **Appearance** tab or in the **Prove your domain** checklist step of the Claude Console. The address has to be on a domain of your own, which rules out a hosting service's shared domain. You also need the ability to change that domain's DNS records. The exception is a domain that your organization has already proven.